After copying a storage ID out of an old chat thread, the developer of a sports-commentary generator can't link a workspace to the team's Amazon S3 bucket. The Admin API answers with `storage_not_attachable`.

The request belongs to customer-owned storage in Enterprise Frontier Safeguards (EFS, in beta), which keeps a workspace's Sealed Safety Data in the customer's bucket. The code has two stated causes. Either the bucket isn't activated, or `external_storage_id` doesn't name External Storage in this organization. An External Storage is Anthropic's record of a bucket, not the bucket itself.

For a wrong ID, correct it. For a bucket that isn't activated, ask Anthropic to check the setup, shown here with the Python SDK:

```python
import anthropic

client = anthropic.Anthropic()

storage = client.beta.organization.external_storage.activate(
    "estrg_01SDCCSbTxrXDpWc1phhtcfK"
)
print(f"status: {storage.status.type}")
```

A passing check makes the status `available`. Then send the attach request again. If the error's `message` gives another reason, contact the Anthropic account team.